**Our Vertex AI deployment uses an older Claude model with a tuned `temperature`. Do Anthropic's retirement dates settle whether that works?**

No. Google Cloud Vertex AI and Amazon Bedrock each set their own retirement schedules, so check what your platform still serves. Older Claude models that remain available there accept `temperature`, `top_p` and `top_k`, with the exception that API version `2026-10-21` rejects all three on every model.

If the platform has already retired the model your call pins, the sampling question has to wait. Choose a replacement model first, because it determines whether the setting survives: Claude Sonnet 4.6 accepts these parameters on `2023-06-01`, for instance, while Claude Opus 4.7 and later return a 400 for any request that includes one.